**The `files[]` parameter of Create Skill**

`files[]` is the body parameter of the Claude API's Create Skill endpoint, `POST /v1/skills`, that carries the files making up the new Skill. Its type is an array of files. The request body is form-data, sent with `Content-Type: multipart/form-data`. In curl, the header and the upload look like this:

```bash
curl https://api.anthropic.com/v1/skills \
    -H 'Content-Type: multipart/form-data' \
    -H 'anthropic-version: 2026-10-21' \
    -H "Authorization: Bearer $ANTHROPIC_API_KEY" \
    -F 'files[]=@/path/to/file'
```